**Two identifiers to record for programmatic tunnel access**

A federation rule ID beginning with `fdrl_` and an organization ID are the values to keep before installing a Claude Platform MCP tunnel (research preview) with programmatic access, the path where the setup component authenticates through Workload Identity Federation. If that component will create the tunnel, make the rule yourself at `platform.claude.com/keys/workload-identity` in the Claude Console. If you are creating the tunnel in the Console, the control to turn on at creation time is **Set up programmatic access**.